A partner at an investment firm complains that his team has piles of figures on its holdings and spends its time fetching them. Nicholas Lin, Head of Product for Financial Services at Anthropic, described the same problem in Anthropic's case study on Chronograph. "The private capital industry generates massive amounts of portfolio data, but traditional tools often create friction in accessing insights," he said. He pointed to the link between Chronograph's portfolio monitoring platform and Claude's interface, which in his words enables "institutional investors to unlock the full potential of their data—moving from data retrieval to strategic insight in seconds." The link is Chronograph's Model Context Protocol (MCP) server, available as a Claude direct connector in the Claude Partners Directory, for data managed on Chronograph's platforms.